**Q: Checking my mental model of the Rivet orchestrator from the Zoom plugin for Claude: an event arrives, Rivet consumes it, my own code runs, and then Rivet makes the call back out to Zoom. Correct?**

Yes, that matches. The Zoom plugin's "Rivet Event-Driven API Orchestrator" guide, which describes a Node.js backend built on Rivet, writes the architecture this way:

```text
Zoom Events -> Rivet webEventConsumer -> business logic -> Rivet endpoints.* -> Zoom APIs
```

Rivet shows up on both sides of your code. Inbound, Zoom events reach Rivet's `webEventConsumer`. Your business logic comes next, in the middle of the chain. Outbound, that logic goes through Rivet's `endpoints.*`, which is the last stage before the Zoom APIs themselves.